**Is there some checklist that proves a rubric is sound without running it?** I'd like to save the judge calls on our Claude summarizer's eval.

No checklist does that. A rubric, meaning the criteria a judge model scores against, can read sensibly in the abstract and still reward the wrong thing once it meets real outputs. The only way to catch this is to look at what it actually does.

Run the grader on a handful of cases and put each grade beside the output it was given for. Suppose a criterion about thoroughness ends up favoring padded summaries: the wording won't tell you, but reading a padded summary with a high grade will. A few cases are enough to start.